Getting a quick answer from the Claude API in Python combines three choices: the fastest model, Claude Haiku 5.5; its cheapest and fastest effort level, `low`; and an output limit of 1024 tokens, which leaves space for thinking. All three are arguments to `client.messages.create` in the Anthropic Python SDK. The reply is then extracted with `next(...)`, which picks the first text block in `message.content`.

```python
client = anthropic.Anthropic()

message = client.messages.create(
    model="claude-haiku-5-5",
    max_tokens=1024,
    output_config={"effort": "low"},
    messages=[{"role": "user", "content": "..."}],
)
answer = next(block.text for block in message.content if block.type == "text")
```